**Reply to an internal help request about Security posture results**

Hi Tomás,

Here are answers to your three questions about the Compliance API's Security posture endpoint, `GET /v1/compliance/organizations/{organization_id}/security_posture`.

You asked whether your Compliance Access Key needs a new scope, since it holds `read:org_audit` and the example you copied used `read:compliance_org_data`. It does not. Either scope permits reading these results, as long as the key covers the organization that you put in the path.

Your 404 most likely comes from the path value. You pasted the organization's name, and `organization_id` has to be the `uuid` that List organizations returns for a linked organization. Anything else gets a 404. Should you see a 400 after correcting that, check two things: the `anthropic-version` header must be present, and the URL must have no query parameters of any kind.

On the spreadsheet column you want to title "Attested: yes/no," I would not fill it from whether `attestation` is `null`. That field holds a control's Security posture attestation, and the shortcut goes wrong both ways:

- A "yes" can be wrong, because the object is also shown while the attestation is not in effect. Look at its `state`.
- A "no" can be wrong, because `null` does not establish that nobody attested. The field is `null` whenever `status` is `descriptive`, `not_applicable`, or `not_evaluated`, and there are further cases in which the response leaves an attestation out.

A column titled "Attestation shown," placed next to `status` and the attestation's `state`, would say only what the response supports.

Best,
Hannah